A Zoom Team Chat webhook server may receive an event type its code doesn't recognize. The Zoom plugin (partner-built, in Anthropic's knowledge-work-plugins repository) says in its webhook guide that a `switch` like the following crashes when new events arrive:

```javascript
switch (event) {
  case 'bot_notification':
    return handleBotNotification(payload, res);
  // Missing default case - crashes on new events!
}
```

Its remedy is to log the event with `console.log('Unsupported event:', event)` and answer `res.status(200).json({ success: true })` anyway, both placed in a `default` case.